Consolidation week has arrived at an audiobook marketplace, where a synopsis writer runs Claude Mythos 5 through the Messages API on Amazon Bedrock with a setting that keeps token use modest. An architect proposes relocating it to another AWS option.

The setting is the effort parameter, sent as `output_config.effort`, which trades thoroughness for token efficiency. Among AWS platforms, the writer already sits in the only place that lists it for this model. Claude Mythos 5 appears for effort on the Amazon Bedrock Messages API, and it is absent from Managed Agents on Amazon Bedrock, from Amazon Bedrock (bedrock-runtime) and from Claude Platform on AWS.

A move would require a different model. Claude Mythos 5.1 is listed for effort on both Amazon Bedrock APIs and on Amazon Bedrock (bedrock-runtime), whereas Claude Platform on AWS lists no Claude Mythos model.